Images, shared volumes and logs are three places where a session's credential must not appear in a self-hosted Claude Managed Agents deployment. The single correct destination is the sandbox handling that particular session. This applies to the credential Anthropic attaches to a claimed work item, which grants event posting and memory store access for one session. It is called the work-item `secret` and travels as `ANTHROPIC_WORK_SECRET`.